Most life sciences organizations deploy more than one Claude surface (that is, more than one Claude product), according to Anthropic's product guide for Claude Science. The guide divides the work between them. Scientific discovery comes surrounded by document work, software work and enterprise work, and Anthropic assigns those surrounding tasks to its other Claude products. For the scientists themselves, the surface that the guide describes as built for them is Claude Science.